**When does streaming Claude in Python need a `with` block?**

*New to the Anthropic SDK. Some streaming samples start with `with`, others go straight into `for`. What's the rule?*

It follows from the method you call. `client.messages.stream(...)` is opened as a context manager, meaning a `with ... as stream:` statement, and you read from `stream` inside the block. The result of `client.messages.create(..., stream=True)` can go directly into a `for` statement, where each item is an event with a `type`.

```python
msgs = [{"role": "user", "content": "Name three rivers"}]

with client.messages.stream(model="claude-opus-5-6", max_tokens=64000, messages=msgs) as stream:
    for event in stream:
        print(event.type)

for event in client.messages.create(model="claude-opus-5-6", max_tokens=64000, messages=msgs, stream=True):
    print(event.type)
```

The `with` form is the recommended helper and offers `text_stream` and `get_final_message()`. The direct loop gives raw events with lower memory use and builds no final message.